**Say my Claude chat has about 50,000 cached tokens, the last reply was 800 tokens, and the user types 200 more. How much gets written to cache next?**

About 1,000 tokens, provided the loop is healthy and the breakpoint (the `cache_control` position that ends the cached prefix) moves to the newest turn. Claude API cache writes bill only the delta past the highest cache hit. The earlier 50,000 tokens are read back and appear in `cache_read_input_tokens`, while `cache_creation_input_tokens` is roughly the previous assistant output plus the newly appended input: 800 plus 200 in your case.

The write premium of about 1.25× therefore applies to that small increment. If the field shows something near 51,000 request after request, the whole conversation is being rewritten and the cause needs investigating.